**How does Anthropic announce that a Claude model is retiring?**

*Experienced dev, new vendor. What channels carry the news, and is there a minimum lead time?*

There are two channels. Anthropic posts the retirement ahead of time on its model deprecations page (https://platform.claude.com/docs/en/about-claude/model-deprecations). It also emails customers who have active deployments of that model on the Claude API.

The minimum is 60 days' notice before retirement, and that figure is stated for publicly released models.

Email isn't something to depend on if you reach Claude through a cloud platform. That caution includes cloud platforms Anthropic itself operates, such as Claude Platform on AWS and Microsoft Foundry. In that case, look up the retirement dates that apply to your platform.